Before any custom tool code executes for a Claude Managed Agents session (beta), a Java client has to rule out two situations. In the first, the call still needs confirmation, so running the tool right away would skip a required step. In the second, the call has been refused, so the tool stays idle and nothing is sent back for it. Both situations are reported in one place on the tool call event, the `evaluated_permission` field: `ask` marks the call to confirm first, and `deny` marks the call to leave unrun and unanswered.